**A coworker told me compiled schemas for Claude's strict tools get wiped exactly 24 hours after the first request. True?**

Your coworker has the number right but the starting point wrong. With strict tool use (`strict: true` on a tool definition in the Claude API), tool schemas are cached temporarily for up to 24 hours counted from their most recent use, not from the first time you sent them. Say an agent calls a strict `search_hotels` tool on Monday morning and again on Monday evening with the same schema. The 24-hour window is measured from the evening call. Note also that 24 hours is an upper limit ("up to"), not a fixed duration. The cached item is the tool schema, which is kept apart from message content.